**Q: Which hours sources does Claude for Manufacturing's quote-build skill distrust?**

The skill takes hours from a ladder of rungs: routing, actuals, confirmed design, first principles. A routing for an earlier drawing revision is shown as superseded and never prices the new revision, so hours come from the next rung. Actuals that agree to within 1% are marked `probable_standard`; they are shown but never rank above a geometry-derived estimate. A geometry estimate still in `draft` supplies no hours without the estimator's say-so in the run, recorded on the internal sheet.

A value in the Plant context block tagged `assumed` is used and labelled, and it is named as a variance driver where it explains more of a gap than the threshold.